A nonprofit's treasurer keeps donated tokens in several wallets and wants to see what each token cost and earned, wallet by wallet.

TRES Finance has two similarly named balance queries, and the tres-cost-basis skill in the TRES Finance plugin for Claude Code is explicit about which one fits: use `assetBalance`, not `organizationBalance`. The `assetBalance` query returns per-wallet asset rows, one for each asset-wallet pair, and each row carries a nested `costBasis` field from `FifoCostBasisQuery`. A shortened version of the skill's query shows the shape:

```graphql
query AssetBalanceWithCostBasis($limit: Int, $offset: Int) {
  assetBalance(limit: $limit, offset: $offset) {
    totalCount
    results {
      asset { symbol name }
      belongsTo { name }
      costBasis {
        totalCost
        totalRealizedGains
      }
    }
  }
}
```

With these rows, the treasurer gets total cost and realized gains for each token in each wallet.